**Choosing a sample group when a GEO study mixes data types**

A single GEO study can hold more than one kind of data; GSE110004, for instance, has both paired and single RNA-Seq groups. For such studies, the GEO/SRA acquisition guide in the nextflow-development skill of Anthropic's bio-research plugin recommends picking from a numbered menu. Each entry gives the number of samples, the GSM range and the size, and entry [0] downloads everything (49 samples for GSE110004). That menu is the interactive mode of `sra_geo_fetch.py download`, enabled with `-i`:

```bash
python scripts/sra_geo_fetch.py download GSE110004 -o ./fastq -i
```